New hires on Lena's editorial team keep asking which model and effort level to choose before their first task, so she hands out a checklist. Her administrator can set that starting point in Claude Desktop on third-party (3P), the deployment whose model picker comes from the organization's configuration.

The key `defaultModelEffort` sets the effort level at which the default model starts. It sits at the top level of the configuration, beside `inferenceModels` rather than inside a model's entry. The default model is the first entry in `inferenceModels`.

```json
{
  "inferenceModels": [
    { "name": "claude-sonnet-5", "maxEffort": "high" },
    { "name": "claude-opus-5", "maxEffort": "high" }
  ],
  "defaultModelEffort": "medium",
  "alwaysStartWithDefaultModel": true
}
```

With these values, an editor who begins a new task finds Claude Sonnet 5 already selected at medium effort. The **Effort** control still offers low, medium, and high.